**Get Claude Code Usage Report (Claude API)**

Get Claude Code Usage Report is an endpoint in the beta Organization part of the Claude API. It retrieves usage metrics for the people who use Claude Code, and those metrics are aggregated by day. Anthropic's reference gives two uses for the data: it enables organizations to analyze developer productivity and to build custom dashboards.

```
GET /v1/organizations/usage_report/claude_code
```